A 500 KB file attached by path to a hillclimb eval report (claude-api skill, state schema v2) is inlined as `data:` when the report is built. A 5 MB file attached the same way appears as a download chip instead, because inlining applies only to paths under 2 MB. Such paths are written relative to the flow root. A `data:` URI or a URL is also accepted in place of a path. All three forms go in the same string field, `ref`, on the `Attachment` object.